`status: truncated` is how a Claude API eval reports an answer that a token or context limit cut off. A row with this status is counted and displayed, but it is not averaged into the score as a wrong answer. To find out whether clipping can happen, compare the longest prompt in the case set and the longest plausible correct answer with the configured context window and `max_tokens`.